Mei maintains a billing service whose configuration lives in AWS Systems Manager. She wants Claude sessions to look up a few settings there, and she asks her administrator to add that service to the places sessions can call with the company's cloud identity.

The administrator runs Claude Code's self-hosted Agent Proxy and declines. Calls through an `aws_credentials` or `gcp_access_token` entry run as the proxy's own cloud identity, so a session that reaches a secret store could read the proxy's cloud secrets. Secret and key stores must stay out of that entry's `allowed_hosts`, the field that lists permitted hosts. Examples are AWS Secrets Manager, AWS Systems Manager, AWS KMS, Google Cloud Secret Manager, Parameter Manager, and Cloud KMS.

Mei notes that `SELF_HOSTED_AGENT_PROXY_BLOCK_DANGEROUS_CLOUD_CALLS` already includes the `secrets` type. The rule holds anyway, because the blocks from that environment variable are best effort.